To explore emerging trends, growth drivers, competitive context, or expert analysis of a market from within Claude, a user can ask a qualitative question and have it answered from narrative research. The research in question belongs to Passport, from Euromonitor International, and the Claude connector that reaches it is called Euromonitor Passport. Using it takes an active Passport subscription.